The file bridge in Claude Managed Agents (beta) is the pair of routes, both built on the Files API, that carry files between a host application and a session's cloud sandbox. On the inbound route, the application uploads reference data and attaches it to the session as a resource of `type: "file"`. On the outbound route, the agent saves its artifacts in `/mnt/session/outputs/`, and the application lists and downloads them afterwards. A self-hosted sandbox, which runs tools in the developer's own infrastructure, does not have that outputs directory.